**The managed settings override for MCP tool search**

Managed settings let an organization on Claude Code v2.1.227 or later keep MCP tool search on while `CLAUDE_CODE_DISABLE_EXPERIMENTAL_BETAS` is set, although that variable normally turns it off. On a direct connection without the HIPAA configuration, or through a gateway set with `ANTHROPIC_BASE_URL`, Claude Code then keeps sending the tool-search beta header, `defer_loading` tool fields and `tool_reference` blocks. The override does nothing on a cloud provider or when signed in through a Claude apps gateway. It also has no effect in a session that gets the HIPAA configuration, where tool search stays off.